Where should a project begin when its Claude API bill must fall but its answers must stay as good as they are? It begins by caching prompts, tidying input tokens (auditing the prompts is part of that work), tidying its loops, tidying output tokens and processing work in batches. None of these five measures reduces output quality, so they are applied before any lever that exchanges intelligence for cost. In Claude API cost optimization they are known as the free wins.